A web producer is assembling a new landing page with a hero line, a strip of customer logos and an industry banner. None of it states a hard fact, yet she suspects visitors may read more into it.

Anthropic's claude-for-legal repository includes a marketing-claims-review skill, in its product-legal plugin, whose examples of implied claims (meanings a reasonable reader infers) match her page. "Finally, a secure alternative" implies that competitors are insecure; the suggested fix is "Finally, security you can verify". Customer logos shown without context imply that those companies endorse the product, and the caption matters: "Customers include..." is fine, whereas "Trusted by..." implies more. "Built for healthcare" implies that the product is HIPAA compliant, so the skill says to clarify or qualify it.